The SDK Upgrade Workflow in the partner-built Zoom plugin (anthropics/knowledge-work-plugins) sorts the actions required for each hop, meaning each planned jump between Zoom SDK versions, into six categories:

- Auth/token contract changes
- API renames/signature changes
- Initialization/lifecycle changes
- Event payload/callback changes
- Build/dependency/runtime requirements
- Feature removals/deprecations

This classification is step 5 of the workflow, "Extract required actions per hop".